The Therapeutic Antibody Profiler (Raybould et al., PNAS 2019) draws on 242 clinical-stage Fvs and has five guidelines: total CDR (complementarity-determining region) length, CDR-vicinity surface-hydrophobicity patches, positive-charge patches, negative-charge patches and Fv charge symmetry. A related flag set, Jain et al. (PNAS 2017), ran 137 clinical-stage monoclonal antibodies (mAbs) through 12 biophysical assays, and approved mAbs carried the fewest flags. The binder-gauntlet thresholds reference uses both for orientation only, because they are calibrated on clinical IgGs and do not transfer to other folds.